**Q: Will the Claude API bounce a browser tool call with `repeat` set to 500, or do I need my own range checks?**

Write your own. The browser use tool (`browser_toolset_20260801`) states its numeric bounds to Claude, but the API doesn't enforce them, so validation belongs in your executor, the application code that carries out each call. These are the ranges:

| Member | Input | Range | Default |
| --- | --- | --- | --- |
| `scroll` | `scroll_amount` | 1 to 10 notches | 3 |
| `key` | `repeat` | 1 to 100 | 1 |
| `hold_key` | `duration` | 0 to 30 seconds | required input |
| `wait` | `duration` | 0 to 30 seconds | required input |
| `read_page` | `depth` | minimum 1 | 15 |

A `repeat` of 500 falls well outside the limit of 100. Check coordinates against your viewport in the same validation step.